**What do I add to my Python call to turn on fallback for refusals?**

Two arguments, passed to `client.beta.messages.create` next to the usual `model`, `max_tokens` and `messages`: `fallbacks="default"` and the beta header in `betas`. These enable server-side fallback, which has the Claude API retry a refused request on another model within the same call.

```python
client = anthropic.Anthropic()

stream = client.beta.messages.create(
    model="claude-sonnet-5-6",
    max_tokens=1024,
    fallbacks="default",
    betas=["server-side-fallback-2026-07-01"],
    messages=[{"role": "user", "content": "Explain SQL injection defenses."}],
    stream=True,
)
```

The `stream=True` argument makes the call return events that you iterate over with `for event in stream`. The feature is in beta, and the model you name has to be one that supports it; `claude-sonnet-5-6` does.